An orchard cooperative plans to run three copies of a home-written process that executes tool calls for its irrigation-planning agent, using Claude Models on Google Cloud (Anthropic managed). The developer wants the connection check to see them, and asks whether the copies need to identify themselves and whether they can share a name.

In Claude Managed Agents (beta), these processes are workers for a self-hosted environment, and the connection check reads `workers_polling`. With the SDK on your own machine, the Python call is `client.beta.environments.work.stats(environment_id)`, and `workers_polling` should be at least 1.

On this platform, the check counts only workers that send the `Anthropic-Worker-ID` header, so a worker that omits it goes uncounted. Each of the three copies needs an ID that no other worker uses, and each must send that same ID every time it polls for work.